**Q: Weird one: my widget's thumbnails look fine in light mode and disappear completely in dark mode. Any idea?**

Check whether those images use `mix-blend-mode: multiply`. The `build-mcp-app` skill in Anthropic's `mcp-server-dev` plugin notes that multiply blending makes images vanish when an MCP-app widget is in dark mode. Its stylesheet resets the blend mode on thumbnail elements whenever the root carries the `dark` class:

```css
:root.dark .thumb { mix-blend-mode: normal; } /* multiply → images vanish in dark */
```

In the skill's pattern, that `dark` class is toggled from the host context `ctx` according to the host's theme:

```js
document.documentElement.classList.toggle("dark", ctx?.theme === "dark");
```